For `system.message`, the Claude Managed Agents event that appends system context mid-session, support in the Opus, Sonnet and Haiku lines covers Claude Opus 4.8 and later, Claude Sonnet 5.5 and later, and Claude Haiku 5.5. Claude Sonnet 5 is excluded. When the agent's primary model is unsupported, the event is rejected with a validation error named `model_does_not_support_mid_conversation_system`.